**My MCP server uses stdio and it's midway through a long task. Safe to exit Claude Code and come back later?**

Generally no. A stdio server's process stops when Claude Code exits, and an MCP task is a job that the server itself is running. Before you exit, either let the task finish or stop it from `/tasks` (select it and press `x`). There is one exception: if the server's documentation states that its tasks continue after the server stops, you don't need to do either. Remote servers differ here, since their tasks keep running after you exit Claude Code without backgrounding the session.